**Handoff sheet: who does what for role-based access to Claude in Amazon Bedrock**

Two of the three authentication paths for Claude in Amazon Bedrock (the Messages API on the `bedrock-mantle` endpoint) rest on an AWS role. In both, an administrator prepares something first and a developer then uses it. The third path, bearer tokens, is the least preferred, because AWS recommends signing requests with temporary AWS credentials whenever possible.

| | Bedrock service role (recommended) | IAM assumed role |
| --- | --- | --- |
| Suited to | The most secure, long-lived access, with AWS-managed keys | Identity-federated access, with sessions of at most 12 hours |
| Administrator creates | A Bedrock service role | An IAM role scoped to the Claude models |
| Administrator grants | `iam:PassRole` on the service role ARN, to developers | `bedrock-mantle:CreateInference`, on the allowed model ARNs only |
| Who assumes the role | Bedrock, on the developer's behalf | The developer |

**Handoff for the service role.** Once the role exists and the developer holds `iam:PassRole`, the developer calls the API and Bedrock assumes the role. The Amazon Bedrock documentation explains how to associate the role with requests.

**Handoff for the assumed role.** The administrator writes two policies. The trust policy names the identity provider, which can be SAML, OIDC or AWS Identity Center. The permissions policy holds the `bedrock-mantle:CreateInference` grant and limits it to the allowed models. The developer then works in this order:

1. Authenticate through the corporate identity provider.
2. Assume the IAM role.
3. Receive temporary credentials from AWS STS.
4. Sign requests with those credentials.